**Runbook step: does a model change need a tracing review?**

Use this step when someone proposes a different Claude model for a service that is traced with OpenTelemetry, the vendor-neutral standard that records each request as a trace made of spans. The services covered here run on the Claude API and on Claude Platform on AWS.

1. **Skip the per-model support check.** OpenTelemetry is available on every model. A change from `claude-sonnet-5` to `claude-opus-5-6`, or from `claude-opus-5-6` to `claude-haiku-5-5`, leaves OpenTelemetry support in place. Nobody has to hold on to a particular model to get traces.

2. **Do not look for platform-specific model limits.** Wherever a platform supports OpenTelemetry for an API, that support spans all models. This holds for the Messages API and for Managed Agents, the API that runs agent sessions.

3. **For services on the Claude API, confirm which API is called.** Two APIs there have the status "Available" for OpenTelemetry: the Messages API and Managed Agents. Each covers all models, so a model change within either one passes this step.

4. **For services on Claude Platform on AWS, apply the same rule.** That platform has the same OpenTelemetry coverage as the Claude API, with Managed Agents and the Messages API both available on all models.

5. **Escalate if the platform changes too.** Model changes do not affect OpenTelemetry support, but platform changes can. Managed Agents tracing is available on the Claude API, Claude Platform on AWS and Claude Models on Google Cloud (Anthropic managed). A Managed Agents service headed anywhere else needs a full review.

If only the model changes, record "no effect on tracing support" and continue.